`user-profiles-billing-2026-10-01` is the beta header for Linked billing on the Claude API. Linked billing is a beta feature of Claude Platform OAuth through which a customer pays for Claude usage in your product from their own Claude organization. The header isn't needed on all of your traffic. Only requests that send the `billing_policy` field have to include it.